**Making a heavy backdrop shader light enough to run**

Too much GPU work is one reason a Claude Code mod's animated backdrop appears as a still `Svg` in the Claude Desktop Code tab. To learn whether that is the cause, validate the mod's directory with the CLI, for example from `~/.claude/skills/`:

```bash
claude plugin validate ./glow
```

The validator ranks the shader's lines by how much they cost, which tells you where to cut first. Keep simplifying and rerunning until it reports `runs on any GPU`. As long as it still says `needs a fast GPU`, the shader is too heavy.